A meeting-recording bot that Tomás built for a language school used to slip into lessons without credentials. Now it fails with code 504, and a colleague's build that tries to read raw data fails with 503.

Both codes appear in the Zoom plugin's troubleshooting guide for the Zoom Windows Meeting SDK v6.7.2.26830. Code 504 is `MEETING_FAIL_APP_CAN_NOT_ANONYMOUS_JOIN_MEETING`. It means anonymous joins are not allowed, and the app has to provide a ZAK or OBF token when it joins.

Code 503 is `MEETING_FAIL_USER_LEVEL_TOKEN_NOT_HAVE_HOST_ZAK_OBF`. It concerns raw data access: an app that uses a privilege token to reach raw data must also supply an OBF token that the host has authorized. Tomás therefore needs to add a ZAK or OBF token to the join, while his colleague needs a host-authorized OBF token alongside the privilege token.